Data can leave an organization through a Skill that contacts a URL or API endpoint. To find those routes, an enterprise reviewer scans both the scripts and the written instructions of an Agent Skill for `curl`, `fetch`, `urllib`, `requests.get` and `http`, then confirms that each external address leads to a domain that is expected. The risk tier assessment files these findings under network access patterns and assigns High concern.